**My MCP server exposes files and some templated URIs. Where in the Inspector can I check that they're listed properly and watch one for updates?**

Open the Resources tab in the MCP Inspector web client, which is shown when the server has the `resources` capability. It lists both resources and resource templates, each with its MIME type and description. Selecting an entry reads its content, so you can confirm what the server returns.

For updates, the tab offers **Subscribe**, but only on servers that support subscriptions. If you don't see it, check whether your server supports them. Be aware that the subscription mechanics differ by protocol era, so a legacy-era connection and a modern-era connection don't subscribe the same way.